**I'm on Windows and mostly use PowerShell. In a worktree-isolated Claude Code session, which commands get refused for running in the wrong folder?**

Claude Code looks at each command's working directory. In a session isolated in a worktree (started with `--worktree` without `--tmux`, or moved by `EnterWorktree`), it blocks a Bash, PowerShell or Monitor command whose working directory resolves to the main checkout. It also blocks one when it can't verify that the working directory stays outside the main checkout, so an uncertain location is refused too. For PowerShell commands, this working-directory check is the only one Claude Code applies. The separate check for text that redirects git into the main checkout, such as `git -C`, covers Bash and Monitor commands only.